**Why no evaluation begins while a run is in progress**

A developer defines an outcome for a Claude Managed Agents (beta) session, the agent launches a dynamic workflow run, and no evaluation appears during the whole time the run is running. That is the expected behavior, since a running run holds back the start of evaluation. One can begin once the run is over, from the turn that the agent takes in response to the server's off-stream message about the run's end, known as the ending notice.